Quotes for a landscaping software company are drafted by Claude, and the developer has been adding each contractor's account number, like `ACCT-5512`, to a custom header. The hope was that Anthropic could tell contractors apart. The Claude API reads customer identity from a different place.

User profiles handle this. You create one per end customer, and Anthropic returns an opaque ID that starts with `uprof_`. The Claude API reads that ID from the `anthropic-user-profile-id` request header:

```text
anthropic-user-profile-id: uprof_011CZkZCu8hGbp5mYRQgUmz9
```

The value must be the issued `uprof_` ID. The account number never goes there, and a malformed or unrecognized ID gets a `400`. Send the header on every request made for that contractor, so a restriction or ban can apply to that one profile instead of the whole organization. Amazon Bedrock differs: it takes the ID in the request body.